**Why didn't my scheduled task in Claude Code run at the time I set? And where can I see when it's really going to fire?**

That offset is jitter. For session-scoped scheduled tasks (prompts that Claude re-runs inside a Claude Code session, created with `/loop` or the `CronCreate` tool), Claude Code shifts the timing so that many sessions don't call the API at the same moment. A recurring task can start late, and a one-shot task can start early.

To find the next due time, look in your terminal at the row under Claude's `CronCreate` call. After the schedule it shows something like `next run 10:21 AM`. Later, ask Claude to list your tasks and read `next run` in the rows under the `CronList` call. These next run times need Claude Code v2.1.299 or later.